Forty hand-written JSON files define the agents behind a podcast show-notes generator. Each file turns built-in tools on or off by name. After noticing that the SDK distinguishes these entries by an extra field, the maintainer starts a script to add it to every file.

The script isn't needed. In Claude Managed Agents (beta, header `managed-agents-2026-04-01`), an entry in the toolset's `configs` array may leave out `type`, because the server infers it from `name`. A request whose entries set only `name`, `enabled`, and `permission_policy` is valid either way. Both entries below are acceptable:

```json
{
  "type": "agent_toolset_20260401",
  "configs": [
    { "name": "web_fetch", "enabled": false },
    { "name": "web_search", "type": "web_search", "enabled": false }
  ]
}
```

The SDK models entries as a union discriminated by `type`, but that typing doesn't alter the serialized JSON. Responses always carry `type`, even for entries that were sent without it.